Paying more per task, or giving up some quality, can still be part of a successful speed change on a Claude API workload. In a measured latency search, a change succeeds when it shortens the wait on the chosen metric. A change that acts as a limit succeeds when quality holds, with the number of tasks it ended and the new worst case written down. Either success earns the status "kept", and when the success costs quality or money the change is also labeled a "trade".